Every afternoon, a nurse in a pulmonology office sits with a stack of requests asking insurers to approve procedures before they happen. Checking each chart against coverage rules is slow, and patients keep calling to ask when they can be scheduled. This work is prior authorization, and Anthropic's healthcare solutions page describes exactly her problem: these reviews "take hours of cross-referencing while patients wait." Anthropic says Claude helps in three ways. It flags documentation gaps, so a missing piece shows up before submission. It catches who has been overlooked. And it drafts requests that are ready for review. The wording matters for her workflow: Claude produces a draft, and the draft is meant to be reviewed.